# Design note: recording file access by Claude Desktop SSH remote sessions

**Goal.** Keep a record of the files that an SSH remote session reads or writes. In such a session, Claude Desktop runs a remote server and Claude Code on the host.

**Decision.** Audit file access on the host itself, for example with `auditd` on Linux.

**Rejected alternative.** We considered relying on the log of SFTP, the SSH server's file transfer service, and adding options such as `-R` (read-only access) to the `Subsystem sftp` line in `sshd_config`. That log doesn't show every file, and those options don't limit all of a session's file access, for three reasons:

1. Claude Code reads and edits files directly on the host.
2. The Claude Desktop app can list and read files on the host without its SFTP service.
3. With Claude Desktop 4.23118.0 or later, a Windows device can also transfer files, such as attachments, outside the SFTP service. This happens when the device connects with its OpenSSH client and the login asks for a one-time code or a PIN.

**Partial mitigation.** A Windows device that uses the app's built-in SSH client sends those transfers through the SFTP service. The cost is that the built-in client supports less of the user's SSH configuration, and the first two routes remain.

**Disabling SFTP isn't an immediate cutoff.** With Claude Desktop 4.23118.0 or later, some connections from Windows devices provide previews, attachments, the Changes pane, plugins copied from the device, and downloads without the host's SFTP service. There, the features can last up to seven days after SFTP is switched off or breaks, or longer on a connection that is never closed.